A developer preparing for a team demo plans to have Claude Code run the whole tau2-bench comparison in the background in one go. She assumes that background jobs can take as long as they need.

The tau2-bench reference in the eval-audit-and-sweep skill, from Anthropic's "Picking the Right Model" workshop, says otherwise: the Bash tool has a hard 10-minute timeout, and it applies even to background tasks. A subset of the grid, for example one model at low concurrency, may finish inside that limit. The full grid of 14 cells × 3 trials usually will not, where a cell is one combination of model, thinking and effort settings. The skill's answer is a resumable runner, which can be relaunched whenever the timeout fires.